**`resources` fixes a session's memory stores at launch**

`resources` (`Resources` in C# and Go) is the array in a Claude Managed Agents session creation request where memory stores are named. A memory store, currently in beta, is a workspace-scoped collection of text documents that lets an agent carry information from one session into later ones. The set of stores listed at creation is final for that session. Unlike file resources, a memory store cannot be added to or removed from a session that is already running.